**My server answers 413 when an Inference hooks file frame is too big. That blocks the upload, so it's a safe default, isn't it?**

No. HTTP `413` isn't a deny. Anthropic treats a rejected file frame as a webhook failure, and your failure handling setting then applies. Under **Allow the request**, the file goes through without inspection.

The effect can spread beyond files. Outside shadow mode, such failures count toward the circuit breaker, and when it trips, prompt checks stop as well.

This is easy to hit, because many servers ship with body limits far below what frames need. A frame can be up to 64 MiB. To block a file, accept the body and respond with HTTP 200 and a verdict:

```json
{ "action": "deny" }
```

File checks are in beta, and Inference hooks require a Claude Enterprise organization.